Between 30 percent and 98 percent is the cache hit rate that users typically see when they apply prompt caching to batched Claude requests. The figure varies with traffic patterns. Requests in a batch run concurrently and asynchronously, so even prompts with identical cached content are not guaranteed to find it in the cache. For that reason, the Message Batches API offers cache hits only as best-effort.